**Giving Claude a persona in an API request**

A developer who wants a terse reviewer instead of a chatty one can simply say so in the request. Instructions about who Claude should be and how it should respond make up the system prompt. In a Claude API `messages.create` call, that prompt is passed as its own top-level parameter, named `system`, alongside `model`, `max_tokens` and `messages`. Using the Anthropic TypeScript SDK, the line is added to the request object:

```typescript
system: "You are a terse senior code reviewer. Give feedback in one paragraph.",
```